dot. is not limited to Claude artifacts, according to its Claude marketplace listing. The feedback plugin, which creates shareable review links where people leave pinned comments, is described as working with Claude artifacts, Vercel previews, Lovable, v0, or any URL. The four named sources are examples; the final item, "any URL", extends the listing's claim to pages outside those tools.